"How do I know I've finished deciding what to hold constant?" a postdoc asks after two days of sorting his project's choices. The Parameter Strategy phase (Skill 4) of the scientific-problem-selection workflow in Anthropic's Bio-Research plugin answers with a list of deliverables and a checkpoint.

By the end he should hold four things: a complete parameter inventory, a strategic rationale for each fixed or floating decision, a flexibility matrix for contingencies, and a project ensemble, which is a family of related projects. The checkpoint then asks: "Have you fixed 1-2 meaningful parameters while maintaining flexibility?" If his plan turns out too rigid, the instruction is to adjust it. He is done when the four deliverables exist and one or two meaningful parameters are fixed with room left to move.